**Redaction and 6-month retention for shared Claude Code transcripts**

Source code and file contents are not stripped out when a Claude Code user agrees to let Anthropic look at a session. Before upload, redaction covers known API key and token patterns, and the rest of the conversation is sent unchanged. The upload contains the raw session log file, the main transcript, and any subagent transcripts, retained for up to 6 months. Selecting **Yes** on the transcript-share follow-up after the session rating triggers it, except on Amazon Bedrock, Google Cloud's Agent Platform, Microsoft Foundry, and signed-in Claude apps gateway sessions, where the data is saved locally.